Priya runs merchandising analysis for an online grocer. Her buyers want the product catalog as a file they can open themselves, and she also suspects the order records in SAP HANA need a quality check before she builds a forecast on them.

Both jobs fall under the data tools of the SAP HANA CLI plugin, which connects SAP HANA databases to Claude Code. These tools handle import and export in three formats, CSV, Excel and JSON, and they also cover data quality profiling and validation. After installing the plugin and configuring her connection credentials, Priya asks Claude in ordinary language. The plugin's Claude marketplace listing gives two example requests that fit her day: "Export the PRODUCTS table to CSV" for the buyers' file, and "Profile data quality for the ORDERS table" for the check on her order records.